**`k12-check-for-understanding`: output format**

The `k12-check-for-understanding` skill lives in Anthropic's GitHub repository anthropics/k12-teacher-skills and builds a 1–3 item formative check for a math standard. Its output reference file, `references/output.md`, tells Claude to deliver every check as two separate self-contained `.html` files. A single combined file is ruled out, and so is markdown. The file names follow a fixed pattern, in which the topic slug is a few lowercase hyphenated words such as `equivalent-fractions`:

```
cfu_[topic-slug]_student.html
cfu_[topic-slug]_teacher.html
```